`explanation`, `perf` and `transcript` are optional members of `RepResult`, which describes one repetition of an eval case in hillclimb state schema v2 (claude-api skill reports). `explanation` maps metric ids to strings holding the judge's rationale for each metric. `perf` maps perf field ids, which name runtime measurements such as `latency_s`, to numbers. `transcript` is an array of `Turn` objects, each with a `role` and `content`.

```ts
explanation?: { [metric_id]: string },
perf?:       { [perf_field_id]: number },
transcript?: Turn[],
```